**If the readiness check passes on our Linux boxes, that means our distro is supported for Claude Desktop on 3P, right?**

No, a pass doesn't confirm that. The readiness check is a standalone program that tests whether a device can run the virtual machine that Claude Desktop on third-party (3P) uses for tasks. On Linux (beta), it verifies the CPU architecture plus the packages and device access that the virtual machine needs, but it doesn't look at the distribution or its version. Confirm yourself that you have Ubuntu 22.04 or later, or Debian 12 or later. The virtual machine also needs working hardware virtualization and, on Windows, the Virtual Machine Platform optional feature. The check verifies both of those, together with the macOS and Windows system requirements.